**Repositioning the pointer without a click in the Claude beta browser toolset**

Sometimes a browser step only needs the pointer to travel to a new spot, with no button pressed on arrival. In the Claude beta Messages API's browser toolset, an action exists that takes the pointer to a coordinate within the viewport and performs no click there. It is called `mouse_move`, and `BetaBrowserMouseMoveInput` is the name of its input type.